An IT manager at a regional travel agency is preparing for a project in which staff will browse booking pages alongside travelers. He searches for a standalone Zoom product to set up and wants to know what his company must have before the developers can begin.

He won't find a separate product. According to the get-started guide in the Zoom plugin for Claude, the Zoom Cobrowse SDK is a feature of the Zoom Video SDK. Two things are required to use it:

1. A Zoom Workplace account with SDK Universal Credit. Zoom's page "Build platform - create or update account" at https://developers.zoom.us/docs/build/account/ has the details.
2. A Video SDK app in Zoom Marketplace.

With both in place, the team can move on to collecting the SDK credentials, which is the rest of the guide's first step.